**Q: My target isn't PD-L1. What sequences do I need to collect to repeat Binder Gauntlet's control test on it?**

The Binder Gauntlet back-tests page (binder-gauntlet/backtests.md in Anthropic's anthropics/life-sciences repository) checked its screen on PD-L1 with known binders and presumed non-binders. To reproduce that on your target, it says to gather:

- the target's natural partner, from a deposited complex
- any public engineered binder
- known binders in whatever formats exist
- a shuffled sequence
- two or three unrelated folded proteins of similar size
- same-format binders of *other* targets, as decoys

Antibodies among the known binders are to be made single-chain in the same way the page did it, and labelled as your own construction.